At a game studio, a tools developer has written a server that should screen staff prompts before Claude handles them. He holds the **Admin** role in claude.ai and can't make the change that connects it.

The feature he needs is Inference hooks, which hold prompts and tool calls for an allow or deny verdict from an organization's own AI security server. Two conditions govern access. First, the organization must be on Claude Enterprise, because no other kind of organization gets the feature. Second, the person configuring it needs the `organization:manage` permission in claude.ai. Only the **Owner** and **Primary owner** roles carry that permission, and **Admin** does not. The developer should confirm that the studio is a Claude Enterprise organization, then have an Owner or Primary owner do the configuration.